One Secret is yours to protect and another is made for you when Argo CD deploys the MCP tunnel stack in Claude Enterprise with your own certificate authority (CA). Since pruning or a cascading delete could remove a Secret listed among the Application's manifests, the one for your CA has to be kept elsewhere. The other appears when the stack's setup component runs and stores the certificates. You can recognize it by name: an Application called `mcp-tunnel-3`, for example, has its certificates in a Secret called `mcp-tunnel-3`.